Flour, butter and yeast levels live in a bakery's own database, and the production-planning agent asks for them many times per job. The developer would gladly hand that plumbing to a library but is unsure what code would remain.

The Python SDK's session tool runner for Claude Managed Agents, created with `client.beta.sessions.events.tool_runner`, takes three chores. It executes the custom tool calls that are allowed, sends their results back, and reconnects.

Three other chores stay in the bakery's event loop, which runs beside the runner and uses the async client. The loop sends the `user.message` that starts the plan, shows the agent's messages to the head baker, and sends a `user.tool_confirmation` when a call is paused for a decision. The runner does none of these. The loop must also keep reconnecting its own stream until the turn is over. Use the latest SDK, since an older runner can run a denied call.